**My harness automatically resends any incomplete Claude API response with identical parameters. Some come back with `stop_reason: "max_tokens"`. Should those go through the same retry path?**

They should not. That stop reason means the output hit the `max_tokens` cap and was cut off mid-thought. Record it as a failed attempt and do not retry at the same cap. The model cannot see the limit, so it has no way to fit a second try inside it, and the retry bills its own tokens.

Look at the cap itself. For agentic work the usual setting is 64,000 with streaming, unless the Effort documentation recommends another value for your model. Where one truncated attempt is expensive, you can go up to the model's maximum output.